Maya runs a two-person illustration studio and keeps arguing with her partner about whether AI tools are worth adopting. He talks about speed, she talks about hassle, and they never reach a shared way of weighing it. The Production Lens, taught in the Claude Academy course AI Fluency for Creative Work, gives them one. It analyzes creative work through two components. The first, Production Constraints, covers the baseline costs of making the work: Time, Effort and Resources. The second, Technological Complexity, covers how technology acts on those constraints. To apply it, Maya and her partner first describe what an illustration job costs them today, then look separately at how a given AI tool changes each of those costs. The course presents the lens in a 12-minute video lesson.